**Q: Checking myself here. If our product resembles a patented design only in the parts shaped by how the thing works, that overlap might not be covered by the design patent at all?**

That's right. Design patents protect ornamental features only, and functional features are not protected. The infringement-triage skill in the ip-legal plugin of Anthropic's claude-for-legal repository calls this the functional-vs-ornamental filter. If the accused similarity lies in features dictated by function, the skill tells Claude to flag that the overlap may fall outside the patented scope. Note the word "may": the skill raises a flag and does not assess infringement, and it routes anything beyond first-pass triage to a design patent specialist.